A holding company owns a ferry operator, a bus line and a parking business. Each has a Claude Console organization under one parent organization. The ferry operator wants to join a beta for its internal maintenance-log assistant, and group IT worries that activity recording will climb to the parent and fan out to the siblings.

The beta is Enterprise Frontier Safeguards (EFS), available on Claude Platform on AWS. Getting access turns on the Compliance API, which records activity, for the ferry operator's organization. The parent relationship doesn't carry it further: the Compliance API doesn't spread to the parent organization or to the other organizations under it.

A different link does matter. Accepting the EFS terms turns on the Compliance API for any other eligible organization linked to the same Verification Portal profile, so group IT should check that profile.